**The pre-draft gate in `demand-draft`**

The pre-draft gate is a seven-item checklist in the `demand-draft` skill, part of the litigation-legal plugin in Anthropic's claude-for-legal repository. It runs before any drafting of a demand letter. The items, in order, are privilege filter, admission risk, accord-and-satisfaction, settlement-communication posture, privilege waiver scan, tone posture and factual accuracy. Claude is told to stop if the user doesn't engage with the checklist and to proceed only once each item has been engaged. In the skill's words, "A blank-acknowledged checklist is worse than no checklist."